**Q: I'm new to this. How would an AI agent even figure out how to work with STAAD.Pro's API? Do I need to teach it everything?**

Bentley Systems says its OpenSTAAD MCP Server supplies help of its own. The server is a plugin in the Claude marketplace that lets Claude interact with STAAD.Pro models through the OpenSTAAD API, and Bentley's listing describes it as "AI-friendly." By that, Bentley means the server provides three things through dedicated tools: documentation, guidance and feedback. The stated purpose is to help your AI agent ramp up quickly on the STAAD.Pro API.